**What changes when customers apply to Anthropic for EFS directly**

*Anthropic told us our customers apply directly for Enterprise Frontier Safeguards. We accepted the ZDR terms a while back, so I think the paperwork is done. Do we just run the normal eligibility match?*

Both assumptions need correcting. When your customers apply directly to Anthropic for Enterprise Frontier Safeguards (EFS), a separate flow takes the place of the first three onboarding steps: checking eligibility, creating and marking the user profile, and waiting for approval. You don't need the eligibility list or the matching script. As for terms, having accepted the zero data retention (ZDR) terms isn't enough. You must also accept the EFS terms when you set up your organization.